A sensitivity label can leave a Claude Enterprise organization's blocked labels in more than one way, including the disconnection of its Microsoft Entra tenant. The audit log records the removal as `org_sensitivity_label_unblocked`, with `entra_tenant_id` and `label_id`. Blocking a label produces `org_sensitivity_label_blocked`, which has those two IDs plus `signer_oid_hash`, a hash identifying the Microsoft account that signed in, and `role_template_id`, the ID of that account's Microsoft Entra role. Both events are listed as added on 2026-11-23.